**My `while True` loop handles "finished" and "wants a tool". What should it do if Claude stops for some other reason?**

One option is to report it and exit, as the traditional tool calling loop in the Claude Cookbook's programmatic tool calling tutorial does. That Python loop treats any `stop_reason` other than `end_turn` or `tool_use` as unexpected. It prints the reason, returns from the function without another Claude API call, and hands back the first text block. If the response has no text block, a fallback string naming the stop reason is used.

```python
else:
    print(f"\nUnexpected stop reason: {response.stop_reason}")
    elapsed_time = time.time() - start_time
    final_response = next(
        (
            block.text
            for block in response.content
            if isinstance(block, (BetaTextBlock, TextBlock))
        ),
        f"Stopped with reason: {response.stop_reason}",
    )
    return final_response, messages, total_tokens, elapsed_time, api_counter
```